Silent failures in a Zoom custom video app result from calling SDK methods out of order. Video and audio start last, with `stream.startVideo()` and `stream.startAudio()`, on a stream from `client.getMediaStream()`. That call must follow `client.join()`, which follows `client.init()`, which needs a client from `ZoomVideo.createClient()`.

```
1. client = ZoomVideo.createClient()
2. await client.init('en-US', 'Global', options)
3. await client.join(topic, signature, userName, password)
4. stream = client.getMediaStream()
5. await stream.startVideo() / await stream.startAudio()
```

The partner-built Zoom plugin's `build-zoom-video-sdk-app` skill calls this the Zoom Video SDK lifecycle and marks its order as critical.